The life of a row 10 placeholder, which stands in for an activity missing behind an attestation in the Compliance API's daily Security posture check, follows what the endpoint shows. Two consecutive runs without the attestation resolve it. A run that did not read the organization is ignored for this count, and so is a run showing `not_evaluated`: neither advances the count nor resets it. When the attestation appears again, you reopen the existing placeholder.